Kenji's client polls most event types without trouble, but one whose name contains Japanese characters keeps getting `400 Bad Request`. His workaround was to drop the name header for that one request. The MCP Events extension (SEP-3415, created 2026-10-05, status Final) explains why that fails.

On the Streamable HTTP transport, `events/poll`, `events/stream`, `events/subscribe` and `events/unsubscribe` carry the event name from `params.name` in the `Mcp-Name` header. Servers validate it: when the header is missing, or does not match `params.name`, the request is rejected with HTTP `400 Bad Request` and the error `HeaderMismatch` (`-32020`).

The fix is to encode the name and keep the header. An event name that cannot be safely represented as a plain ASCII header value MUST be carried in the Base64 sentinel format that the Streamable HTTP transport defines, whose encoding and validation rules apply unchanged to events.